**Rate selection by the Claude apps gateway usage meter**

The usage meter, which prices requests for spend limits, picks rates in this order:

1. A matching `pricing.overrides` row for the upstream that served the request (v2.1.227 or later).
2. List price for the upstream model ID, when the Claude Code cost table recognizes it. Anthropic, Amazon Bedrock, Google Cloud's Agent Platform, and Microsoft Foundry ID forms are accepted.
3. List price for the mapped `models[].id`, for upstream strings with no model name, such as an Amazon Bedrock application-inference-profile ARN or a Microsoft Foundry deployment name (v2.1.218 or later).
4. The unknown-model tier.